The playbook of Anthropic's forward deployed engineering (FDE) team lists six rules for agent eval sets that hold whichever data the set is built from. Freeze inputs as the agent sees them, with no pre-cleaning or cherry-picking. Match production proportions of common paths, edge cases and known hard variants. Keep the rationale, not just the pass or fail label. Version and lock the set. Keep a held-out set. Agree on sensitive data handling before any of that data moves.